An engineering manager, Beatriz, exports events and metrics from Claude Code to a team dashboard. One of her developers wants Claude to batch repeated edits into a script, but his session reports `OpenTelemetry is on`.

He is asking for Code Mode, the experimental Claude Code feature in which Claude writes JavaScript that makes several tool calls. Since Beatriz wants the dashboard fed, her route is to update Claude Code and meet Code Mode's telemetry settings requirement, which keeps events and metrics on.

A developer who prefers to stay on the installed version, and who can work without OpenTelemetry export, unsets two variables instead:

```bash
unset CLAUDE_CODE_ENABLE_TELEMETRY
unset ENABLE_BETA_TRACING_DETAILED
```

A new session follows either fix. The similar reason `OpenTelemetry tracing is on` concerns traces and has its own list of variables.